**Q: Our repo's settings point Claude Code at our gateway. I opened agent view in that project, and now one background session complains `No LLM gateway`. Is there a config file I should be editing?**

Yes. Add `ANTHROPIC_BASE_URL` together with its credential to the `env` block of a settings file that a respawned session reads. You have two options: `~/.claude/settings.json`, or `.claude/settings.local.json` inside the session's own project.

Once the values are saved, restart the session from your shell:

```bash
claude respawn <id>
```

With this fix you can run the command from any directory, and the session comes back up on the gateway. These steps cover the case where project settings define the gateway for agent view (a research preview); a gateway exported in your terminal has a different fix.